An engineer who has found a useful Claude Code prompt and wants colleagues to see it has two options: build a new place for such tips, or post them where teammates look every day. The second option is the recommended one, because it puts the example in the path of normal work, for instance in a pull-request description that reviewers are already reading. This guidance comes from the Claude Code champion kit, Anthropic's guide for people who help their team adopt Claude Code.